While trimming the list of permitted hosts in a Claude Code cloud environment, Ingrid finds `*.frame.claudeusercontent.com`. Her colleagues share work as artifacts, and she fears that deleting the line will stop sessions from reading them.

For her organization's own artifacts, the entry isn't needed. When the **Allowed domains** list leaves that host out, Claude Code reads artifact content through the session's connection to Anthropic instead.

Two situations do call for the host in an allowlist:

- Sessions in the environment open another organization's public artifacts. Claude Code fetches those from the host directly, so `*.frame.claudeusercontent.com` belongs in **Allowed domains**.
- She is configuring the local Claude Code CLI or a self-hosted runner. The host stays in that allowlist.

Ingrid's team never opens outside artifacts in this environment, so she removes the line there and leaves it in the allowlist for the local CLI.